**Analyzing an issue with Seer and consulting docs from Claude**

To have an issue analyzed with Seer, the relevant tool is `analyze_issue_with_seer`; a Seer Issue Fix run is what generates root cause analysis, according to the Claude marketplace listing that offers this tool. Documentation is handled by a separate pair of tools named `search_docs` and `get_doc`. All three are among the 20 tools provided by the Sentry connector for Claude.